**`workspaces.update` in Python for an activated EFS bucket**

`client.beta.organization.workspaces.update` is the Python SDK method that attaches an activated Google Cloud Storage bucket to a workspace under Enterprise Frontier Safeguards (EFS, beta):

```python
client = anthropic.Anthropic()

workspace = client.beta.organization.workspaces.update(
    "wrkspc_01AbCdEfGhJkLmNpQrStUvWx",
    inference_data_privacy={
        "safeguards_storage": {
            "type": "external",
            "external_storage_id": "estrg_01SDCCSbTxrXDpWc1phhtcfK",
        },
        "human_review": {"type": "disabled"},
    },
    betas=["efs-2026-10-01"],
)
```

The `estrg_` ID identifies the External Storage, Anthropic's record of the bucket. When the call succeeds, that record's status becomes `active`. The attach doesn't take effect right away, so the status is no evidence that data is already reaching the bucket.